**Starting the build after approval**

Build work in the code-modernization plugin for Claude Code begins with the command assigned to the first phase of the plan. That command is `transform` for a cross-stack module rewrite, `uplift` for a same-stack version bump, or `reimagine` for a greenfield rebuild. Running Phase 1's command is the step that comes after the user has approved the Modernization Brief, the plan document written by `/code-modernization:modernize-brief`.